Rafael builds reporting for a furniture retailer's support line. His report labeled event 8 as a camera turning on during a voice call, which made no sense to the floor manager.

He had used the wrong table. Zoom RTMS has a separate enum for Zoom Contact Center voice events, RTMS_ZCC_VOICE_EVENT_TYPE, listed in the partner-built Zoom plugin for Claude. There, 8 is CONSUMER_ANSWERED; it is PARTICIPANT_VIDEO_ON only in the general RTMS_EVENT_TYPE enum. The call events continue with 9 CONSUMER_END, then 10 USER_ANSWERED and 11 USER_END, where a user or agent answered or ended the call. A user placing the call on hold is 12 USER_HOLD, and resuming is 13 USER_UNHOLD. Monitoring has three events: 14 MONITOR_STARTED, 15 MONITOR_TRANSITIONED and 16 MONITOR_ENDED. Value 17 is TAKEOVER_STARTED.